**`stated` and `inferred` datums in rfq-to-quote**

`stated` and `inferred` are the two marks that the rfq-to-quote skill in Claude for Manufacturing gives to datums when a part is modeled from a drawing. A datum is `stated` when the drawing identifies its feature. When the drawing references a datum in a feature control frame without identifying the feature, the datum is assigned from the dimension scheme and marked `inferred`. Every inferred datum becomes a question for the estimator at Gate 3.